**`self-hosted-files-2026-12-09`: the operations it gates**

The beta identifier `self-hosted-files-2026-12-09` unlocks the Files API, which is in preview on a self-hosted Claude Managed Agents server. Five kinds of request depend on it: uploading a file, listing files, reading a file, downloading a file, and using a file. Leave it off any of them and the server returns a `400` error. The identifier is meant only for your own server, and Anthropic's hosted service refuses requests that carry it.